At a small charity, Amara's grant reports come out differently each quarter because she describes the steps to Claude from memory. The method that her team refined over years lives mostly in her head.

Skills in Claude Cowork are made for this. A skill is an instruction file that lets Claude complete a specific task in a repeatable way, and it can encode personal best practices as well as a team's expertise. There are two ways to use one. Amara can name it directly in the form `/skill-name`; if hers is called grant-report, she types:

```
/grant-report
```

Or she can describe the task in plain language, such as "prepare this quarter's grant report", because Claude can recognize when a skill applies and load it.